Truncated text answers in the Python tool runner

The tool runner in the Claude API's Python SDK, the beta helper `client.beta.messages.tool_runner(...)`, treats a truncated text answer as simply the final message. With `stream=True`, the caller reads that message through `stream.get_final_message()` on the turn's stream. Its `stop_reason` is neither of the two continuing values, `tool_use` and `pause_turn`, so code that mirrors the history appends it as the assistant turn and stops there.